A backend engineer at a logistics company notices that the server behind his Claude-powered assistant keeps growing. Every new ability means another description of what Claude can call, plus another function that runs it, and all of it sits in his own codebase. He would like that weight to live somewhere else.

Moving it is exactly what Model Context Protocol (MCP) does. MCP shifts the burden of both tool definitions and tool execution away from the developer's own server and onto dedicated, specialized MCP servers. A tool definition tells Claude what an action is, and execution is the code that carries it out. With MCP, the engineer connects his server to an MCP server for the outside service he needs. That MCP server defines the tools and runs them, so his server stops authoring and executing them itself.